**The September 4, 2024 retirement announcement**

On September 4, 2024, a retirement notice went out from Anthropic to developers on two model families. It told them that the models they were calling would soon be withdrawn, and on November 6, 2024 that happened. The families were Claude 1 and Claude Instant. Both now have the status Retired, so a Messages API request on the Claude API that names one of them gets a 404 `not_found_error`. Amazon Bedrock and Claude Models on Google Cloud (Google managed) are partner-operated and keep schedules of their own.